# Worked Example: Building a Claude Code Plugin Agent by Hand

Of the two creation methods in the plugin-dev toolkit's agent-development skill (`anthropics/claude-plugins-official`), one is AI-assisted generation with a prompt pattern extracted from Claude Code. This example follows the other, manual creation, which has seven steps. An agent here is an autonomous subprocess defined in a Markdown file with YAML frontmatter.

The author first chooses an identifier, `code-reviewer`, and writes a description with examples. The third step is the model, usually `inherit`, and the fourth is a color. Tools are defined fifth, if access is being restricted. The system prompt comes sixth. With the skill's placeholders left in, the file looks like this:

```markdown
---
name: code-reviewer
description: Use this agent when [condition]. Typical triggers include [trigger 1] and [trigger 2]. See "When to invoke" in the agent body.
model: inherit
color: blue
tools: ["Read", "Grep"]
---

You are an agent that [does X].

## When to invoke

- **[Scenario A].** [Description.]
- **[Scenario B].** [Description.]
```

Four of these fields are required: `name` in lowercase with hyphens, `description` as prose triggers, `model` as one of `inherit`, `sonnet`, `opus` or `haiku`, and `color` as a color name. The `tools` array is optional.

The seventh step saves the file following the pattern `agents/agent-name.md`, which here gives `agents/code-reviewer.md`. A plugin keeps its agents in the `agents/` directory, and the skill states that every `.md` file there is auto-discovered. Namespacing is automatic too: the form is `agent-name` for a single plugin and `plugin:subdir:agent-name` when subdirectories are used.